# Troubleshooting: commands and hooks that fail inside Claude Code

Several failures in hooks and Bash commands trace back to what Claude Code passes to its subprocesses. Most involve `CLAUDE_CODE_SUBPROCESS_ENV_SCRUB`, the variable that, when set to `1`, removes credentials from subprocess environments.

### A nested `claude -p` fails with `Not logged in`

This one happens with the scrub on or off. A `claude -p` run started from a hook or Bash command never inherits `CLAUDE_CODE_OAUTH_TOKEN`. Give it a credential such as `ANTHROPIC_API_KEY` in that hook or command:

```bash
ANTHROPIC_API_KEY="<your key>" claude -p "Summarize the staged changes"
```

### A script reports a missing variable

Check whether the scrub is set to `1`. It removes `ANTHROPIC_API_KEY`, `AWS_SECRET_ACCESS_KEY`, and `CLAUDE_CONFIG_DIR`. Variables named like credentials, for example `NPM_TOKEN` or `DB_PASSWORD`, go too, and so does a `DATABASE_URL` containing a password, because the value has the look of a credential. If the script truly needs one of them, leave the scrub unset.

### A package index URL has lost its login

When `PIP_INDEX_URL` or `NPM_CONFIG_REGISTRY` contains a password, the scrub keeps the URL but drops the username and password from it.

### `ps`, `pgrep`, or `kill` can't find a host process on Linux

With the scrub on, Linux Bash subprocesses run in an isolated PID namespace. Its purpose is to stop them from reading host process environments through `/proc`, and the side effect is that these tools can't see or signal anything on the host.

### Sandbox credential hiding isn't applied

On Linux and WSL2, the scrub can also turn off the list of credentials that the sandbox hides by default.